**How to check whether a Managed Agents agent can spawn session threads in Terraform**

These steps use the `anthropic_beta_agent` data source from the Anthropic Terraform provider, which is in public beta. All of the multiagent values below are read-only.

1. Retrieve the agent. `agent_id` is required. `version` is optional, and omitting it returns the most recent version.

2. Look at `multiagent`. A null value means that the agent is single-threaded.

3. Open `multiagent.multiagent_20261001` and pick the right attribute of its three. Spawning session threads is covered by `subagents`. The other two answer different questions: `workflows` covers starting workflow runs, and `advisor` covers whether the session's primary thread can consult an advisor model.

4. Do not expect `true` or `false`. Like `advisor` and `workflows`, the `subagents` attribute is expressed as nested `disabled` and `enabled` blocks. There is nothing to read inside `disabled`, because that block has no attributes.

5. Read the two attributes of `subagents.enabled`. `predefined_agents` lists the saved agents that this agent can spawn as session threads, each resolved to a specific version. `inline_agents` reports whether the agent can define inline agents, which are not saved, when it spawns those threads.

6. Go through the `predefined_agents` list. Each entry supplies two values, an `id` of type String and a `version` of type Number. The full path is:

```text
multiagent.multiagent_20261001.subagents.enabled.predefined_agents
```